`messages=history[:2]` limits an on-demand compaction request (Claude API beta) to the oldest turn, one user message and its reply, so the later turn stays out and can be kept. With the Python SDK, where `MODEL` is `"claude-fable-5-1"`, `BETAS` lists `compact-2026-09-04` and `thinking-binding-controls-2026-08-01`, and `SYSTEM` and `THINKING` match the earlier requests:

```python
summary = client.beta.messages.create(
    model=MODEL,
    max_tokens=16000,
    system=SYSTEM,
    betas=BETAS,
    thinking=THINKING,
    messages=history[:2],
    compaction={"type": "summarize"},
)
if summary.stop_reason != "compaction":
    raise SystemExit(f"No summary: {summary.stop_reason}")
```

Any `stop_reason` other than `"compaction"` means that no summary was produced.